**I thought dollar caps were the only way to rein in Claude Enterprise costs. Is there anything else?**

Caps are one of two kinds of control. Spend limits set how much can be spent and by whom, and you can set them by group. Model settings are the second kind: they shape how many tokens a task uses along the way, and you can set them by custom role. Model settings include the default model that new conversations start on, model access (which models are available at all), and effort level, where higher effort uses more tokens than lower effort. In a Claude Enterprise organization on usage-based billing, the Owner or Primary Owner role can change spend controls.